**Is AWS the only place a self-hosted Managed Agents server can offload credential secrets?**

*A colleague told me it's either Secrets Manager or nothing.*

Your colleague's list is three short. A self-hosted Claude Managed Agents server can keep the secrets of vault credentials in AWS Secrets Manager, Google Cloud Secret Manager, Azure Key Vault, or HashiCorp Vault. You pick one by adding a `secret_store` block to the server's settings file, with `type` set to `aws_secrets_manager`, `gcp_secret_manager`, `azure_key_vault`, or `hashicorp_vault`. An external manager is optional: when the block is absent, the server stores the secrets in its own database. Decide early, because after you change `type` or remove the block, the server stops finding the secrets that it wrote earlier until you restore the old values.